**`https://cognitiveservices.azure.com/.default`**

`https://cognitiveservices.azure.com/.default` is the `entra_scope` value the Claude Office add-in uses for keyless Foundry, where users authenticate with Microsoft Entra and no API key. The add-in signs each user in through Nested App Authentication against the organization's Entra app. That per-user delegated flow pairs with the app's Azure Cognitive Services `user_impersonation` permission, whose audience is `https://cognitiveservices.azure.com`. Claude Desktop's Foundry sign-in uses the same scope, so an Entra app already registered for Claude Desktop works unchanged.